**I've set up AI analytics tools before, and I'm assuming MotherDuck's Claude integration needs a semantic model built first. How much setup should I budget for that step?**

According to its Claude marketplace listing, a semantic model isn't a prerequisite. The listing states that the MotherDuck integration, which connects AI assistants to your MotherDuck data warehouse, "Works with real-world data without requiring semantic models or pre-configuration." So the claim covers both parts of your concern: it asks for neither a semantic model nor pre-configuration before the assistant works with your data.